To list a corporate launcher's path and arguments as separate elements for Claude Code, begin the value with `[`, which makes Claude Code read it as a JSON array of strings. A settings file needs that array wrapped in a JSON string, with each inner quote escaped:

```json
{
  "env": {
    "CLAUDE_CODE_PROCESS_WRAPPER": "[\"/opt/corp/launcher\", \"--profile\", \"cc\"]"
  }
}
```

The string holds the array `["/opt/corp/launcher", "--profile", "cc"]`. This form works for `CLAUDE_CODE_PROCESS_WRAPPER` from v2.1.208, except on Windows, and for the `processWrapper` setting from v2.1.210.